# Prompt review: tightening messages before they reach Claude

A colleague asked for feedback on how they use the Claude app for editing, with the aim of spending fewer messages against their usage limits. Their drafts and the review comments follow.

**Draft opening message**

> Can you look at my newsletter?

*Comment 1:* This is a vague query that may require clarification. State what help you need, such as a shorter introduction or a consistent tone. Clear, detailed instructions let the work start sooner.

*Comment 2:* The background is missing. Say upfront who reads the newsletter and what it should achieve, since relevant context helps Claude understand your needs.

*Comment 3:* You mentioned also wanting a subject line and a summary. Those requests are related, so combine them with the first one. Thinking through the need, the related questions and the background before starting reduces back-and-forth messages.

**Revised opening message**

> Edit the newsletter below for a gardening club whose readers are mostly beginners. Shorten the introduction, keep the tone friendly, suggest a subject line and write a two-sentence summary. [full text]

*Comment 4:* Reread this for clarity and completeness before sending. A moment of review reduces the need for follow-up messages.

**Draft later message in the same chat**

> My readers are gardening club members, mostly beginners, and I want a friendly tone. Please add a closing paragraph.

*Comment 5:* The repetition is unnecessary. Claude remembers earlier context within a single chat, for all users on any plan. "As mentioned earlier, the readers are beginners; please add a closing paragraph" does the job.